`THIRD_PARTY_NOTICES.md` is a file in Anthropic's GitHub repository anthropics/skills, the repository that holds Anthropic's implementation of skills for Claude. The file sets forth attribution notices for third-party software that may be contained in portions of the product. Its entries are grouped by license: each heading names a license, such as the BSD 2-Clause License or the GNU General Public License v3.0, lists the components under it, and reproduces the license text.